**Peek only shows me the last turn. How do I see everything a session did?**

Press enter. In Claude Code's agent view, the screen that lists all your sessions, selecting a session gives you a peek at its most recent turn, while pressing enter attaches you directly to that session so you can explore its full transcript. The two actions suit different needs: peek is for a quick look or an inline reply to a pending decision, and attaching with enter is for when you want to read through the whole history of the session.